**Why `ClaudeModel` carries a capability list**

*Can't the Swift package send every option and let the Claude API ignore whatever doesn't apply? I don't see why models need a capabilities value.*

The API doesn't ignore them. Sending a field that a model rejects is a hard error, so the request has to be built correctly from the start. Claude for Foundation Models, the beta Swift package that plugs Claude into Apple's Foundation Models framework on iOS, macOS, visionOS and watchOS 27, handles this through `ClaudeModel`. Each value states what its model accepts in five areas: sampling parameters, effort levels, adaptive thinking, structured output and image input. The package consults that declaration when it chooses which request fields to include. Compiled-in constants such as `.opus5_5` and `.sonnet5` come with correct capabilities.